**The message pump and frozen video in the Zoom Video SDK for Windows**

A message pump is code in an app's main loop that processes Windows messages. The `video-sdk/windows` skill in the partner-built Zoom plugin (anthropics/knowledge-work-plugins) says video freezes when a Zoom Video SDK for Windows app does not process those messages, and it gives adding a message pump to the main loop as the fix. The skill also marks its Windows Message Loop troubleshooting guide as critical, since a missing loop keeps callbacks from firing.